How many workspaces a Claude federation rule is enabled for decides whether the token exchange needs a workspace ID. With more than one, or all of them, it does, although the `org:admin` endpoints disregard the binding. An Anthropic SDK client takes the value from `ANTHROPIC_WORKSPACE_ID`. For the `ant` CLI, that variable reaches the exchange only by way of a federation profile, and the `--workspace-id` flag does not reach it at all. Set `workspace_id` in a federation profile and put the profile's name in `ANTHROPIC_PROFILE`.